Before adding background label rendering to a winery's inventory agent on `claude-opus-5`, the lead developer audits which Claude Platform features the codebase already touches. The goal is for Claude to keep answering stock questions while a render runs for minutes.

Async tools on the Messages API provide that: a custom tool call gets a `tool_result` with `status: "running"` now and its outcome later. The audit sorts the other features into two groups.

Not available together with async tools:
- batch processing
- compaction on demand

Usable with limits:
- the `thread` field
- server tools
- the MCP connector
- programmatic tool calling
- server-side fallback

The winery's nightly batch job therefore can't use async tools, and the chat agent can't rely on compaction on demand once it adopts them. One known limit is that calls to server tools, calls to MCP connector tools and calls made by Claude's code can't be async.